**`invalid_scope` has two causes**

`invalid_scope` comes back from `auth.claude.com` on a Linked billing token refresh (Claude Platform OAuth, beta) for one of two reasons. Either the refresh request included a `scope` parameter, or the `billing:attribution` scope is no longer on your app. The error revokes nothing. Look at the request first for a `scope` parameter and remove it, confirm that your app has `billing:attribution`, and then send the customer's refresh token again.